**My disk filled up in the middle of a build. Will Claude Code tell me that's what went wrong, or do I just get a cryptic error?**

Claude Code 2.1.309 improved disk-full handling in two situations. When a full disk cuts off a Bash command, Claude Code says so and names the folder where you should free up space.

The second case is startup. If you launch Claude Code while the temp volume is full, version 2.1.309 prints a clear message in place of a raw ENOSPC error. A build command interrupted by a full disk falls under the first case, so the result identifies the cause and points to the folder to clear.